To find out which tools a connected Model Context Protocol (MCP) server offers, a Rust client built on the rmcp crate asks its active session for the full list and then reads `tool.name` from each entry. The resulting names can be gathered into a `Vec<String>` for display. The session method that supplies the list is `list_all_tools`, written as `session.list_all_tools().await`.

```rust
let rmcp_tools = session
    .list_all_tools()
    .await
    .context("Unable to list tools from server")?;

let tool_names: Vec<String> = rmcp_tools
    .iter()
    .map(|tool| tool.name.to_string())
    .collect();
```